**Will my Inference hooks server see the system prompt? And why are there two user messages in a row?**

The system prompt is never sent. With Inference hooks (Claude Enterprise organizations only), the transcript that your AI security server receives in a prompt frame covers the conversation up to the current model call: message text, tool calls with their results, extracted attachment text, and earlier turns.

Besides system prompts, it excludes tool definitions, Claude's hidden reasoning, and raw file bytes. A file frame, the separate request used for file checks, is the only frame that can hold a file's bytes.

Exclusions can explain the consecutive messages. When every block in a turn is excluded, the whole turn is dropped, so code that expects `user` and `assistant` to alternate strictly can misread the transcript.